`serverName` entries in Claude Code's `allowedMcpServers` or `deniedMcpServers` list match the label assigned to an MCP server, and they are not a security control in either list. A user can name any server `github`. For claude.ai connectors, the entry is compared with the display name, which can change. Administrators who need to limit which servers can run use `serverCommand` and `serverUrl` entries in a managed allowlist.